One page of results from the Zoho Books connector does not cover a month, so Anthropic's Small Business plugin has Claude continue until `page_context.has_more_page` is false and drop `draft` and `void` documents from the close. Open vendor commitments come from `list_purchase_orders`. Spending comes from `list_expenses`, with `account_name`, `vendor_name` and `status`. Customer invoices come from `list_invoices`, bounded by `date_start` and `date_end`, up to 200 `per_page`, and filterable by `status` (`paid`, `unpaid`, `overdue`, `draft`, `void`). The month-end-prep skill calls these three lists the register.